List Deployments on Claude Platform on AWS is reached at `https://aws-external-anthropic.$AWS_REGION.api.aws/v1/deployments` and returns Managed Agents (beta) deployments. The curl request is signed with `--aws-sigv4` and supplies the AWS access key ID and secret access key through `--user`. It sends four headers: `x-amz-security-token`, `anthropic-workspace-id`, `anthropic-version` and `anthropic-beta`.

```bash
curl https://aws-external-anthropic.$AWS_REGION.api.aws/v1/deployments \
    -H 'anthropic-version: 2026-10-21' \
    -H 'anthropic-beta: managed-agents-2026-04-01' \
    --aws-sigv4 "aws:amz:$AWS_REGION:aws-external-anthropic" \
    --user "$AWS_ACCESS_KEY_ID:$AWS_SECRET_ACCESS_KEY" \
    -H "x-amz-security-token: $AWS_SESSION_TOKEN" \
    -H "anthropic-workspace-id: $ANTHROPIC_AWS_WORKSPACE_ID"
```